**A budget review conversation about the Claude code execution tool**

**Finance lead:** Two of our services use code execution on the Claude API. Why does only one of them accumulate hours?

**Engineer:** The tool is billed in two different ways. Our research assistant sends `web_search_20260209` in the same request. With that tool version or a later one, or with `web_fetch_20260209` or later, code execution calls add nothing beyond standard input and output token costs. Our spreadsheet analyzer includes neither tool, so it is billed by execution time, which is tracked separately from tokens.

**Finance lead:** What is the rate for that time?

**Engineer:** The organization gets 1,550 hours free each month. After that we pay $0.05 USD per hour, per container.

**Finance lead:** The analyzer's scripts finish in seconds, so the hours should be tiny.

**Engineer:** They are larger than the scripts suggest, for two reasons that apply in the time-billed mode. Execution time has a minimum of 5 minutes. A request that includes files is also billed for execution time even if the tool is never called, since those files are preloaded onto the container.

**Finance lead:** Where do we see the activity?

**Engineer:** In the `usage` object of the response:

```json
{
  "usage": {
    "input_tokens": 105,
    "output_tokens": 239,
    "server_tool_use": {
      "code_execution_requests": 1
    }
  }
}
```

The token counts sit at the top level of `usage`. The code execution figure is `code_execution_requests`, nested under `server_tool_use`.